**Addresses for the API, host names for installs and updates**

Installing and updating the Claude Code copy on a proxy VM depends on reaching `claude.ai` and `downloads.claude.ai`, which should be allowed with a firewall able to match host names. Reaching the Anthropic API works differently: it requires a direct route, and the allowlist entries are the API's inbound addresses. Both cases matter when an administrator locks down egress on the VM running the self-hosted Agent Proxy, the public beta proxy that Claude Code self-hosted runners point at. Such an allowlist is optional, but if used, none of the proxy's outbound paths can be missing from it.